Flagged message reads in the Claude Compliance API use a different credential from key-based calls. They take an access token for flagged messages instead of an API key. When such a read returns a 404 `not_found_error` whose message is only `Not found`, the fix is to send that token in place of the key. The wrong credential is not the only possible cause, so a 404 on message reads can have other explanations.